A school district's HR analyst has three years of staff survey results, including rating questions and hundreds of written comments. The superintendent asks how staff are feeling, and the analyst needs to decide what to measure.

Engagement is one of four metric categories in the people-report skill, which belongs to the human-resources plugin in Anthropic's knowledge-work-plugins repository. The skill lists four engagement metrics: survey scores and trends, eNPS (Employee Net Promoter Score), participation rates, and open-ended feedback themes. The analyst's rating questions supply the scores, and three years of them supply the trends. Participation rates show how many staff answered each survey, and the written comments are the material for open-ended feedback themes. The skill is invoked with `/people-report` and a report type, and it accepts an uploaded CSV or a description of the data.